**Q: I'm new to Zoom's SDKs and building a video feature in React Native. Is there a recommended order for setting everything up?**

Yes. The Zoom plugin, a partner-built Claude plugin in Anthropic's knowledge-work-plugins GitHub repository, has a lifecycle workflow page in its video-sdk skill. That page recommends six steps for React Native Zoom Video SDK integrations:

1. Initialize the provider/SDK config.
2. Register SDK event listeners.
3. Join the session using a backend-signed JWT token.
4. Drive media and features via helpers.
5. React to event callbacks for UI and session state.
6. Leave the session and clean up SDK resources.

The first two steps happen before the app joins, and the last one closes the session out.